Custom roles on Claude Enterprise plans are assigned to groups, not directly to individual members. One way to make the assignment is to go to Organization settings > Roles, click the role, select one or more groups in the groups selector, and click "Save role." The other is to assign the role while creating or editing a group in Organization settings > Groups. Members of the group receive the role's permissions only when their own role is set to "Custom."